**Q: Which commands in Anthropic's Finance & Accounting plugin book entries and tie out balances, and what does each one cover?**

Two slash commands handle that work. `/journal-entry` prepares journal entries: it generates accruals, fixed asset entries, prepaids, payroll entries and revenue entries, with proper debits and credits and supporting detail.

`/reconciliation` deals with account reconciliation. It compares general ledger (GL) balances to subledger, bank or third-party balances and identifies the reconciling items.

The plugin's README, in Anthropic's anthropics/knowledge-work-plugins repository, shows both in use for a sample month:

```
/journal-entry prepaid 2024-12
/reconciliation accounts-receivable 2024-12
```

The first amortizes prepaid expenses and the second reconciles the accounts receivable subledger. The plugin does not provide financial, tax or audit advice.